Buying a trip means weighing flights, hotels, cars and dozens of options against each other, which one travel company calls among the most complex things a person buys. Its answer is an AI assistant that handles all of that in a single conversation and brings forward the best options and value. The company says it built the latest generation on Claude because, in its view, Claude models are good at such reasoning. The assistant is Penny, described in a testimonial in Anthropic's article on commerce agents.